A buyer finds that the same key appears on two rows of an export and hopes the software will keep the right one or add them together. The `data-consolidate` skill in Claude for Manufacturing does neither. It says duplicate keys have no automatic fix, ever: Claude surfaces both rows and lets the user say which is real. The instruction is "Never pick, never sum."

The same holds for two other kinds of unmatched record. Orphan records, such as a routing for a part the item master does not hold, and genuine one-sided records have no automatic fix either. The skill's reason is that they are questions, not formatting problems. Claude reports them with the evidence that bears on which explanation fits, and the decision stays with the buyer or whoever owns the record.